`window.zoomSdk` is the global that the Zoom Apps SDK defines when a page loads it from the CDN script `https://appssdk.zoom.us/sdk.js`. The Zoom plugin's `zoom-apps-sdk` skill marks a warning about it as critical: declaring `let zoomSdk` causes "SyntaxError: redeclaration of non-configurable global property". The fix is to store the SDK under a different variable name. The conflict applies only to the CDN approach and does not affect the npm import.

```javascript
let sdk = window.zoomSdk;  // Use a different variable name
```